**Session token verification is offline**

`CLAUDE_CODE_SESSION_ACCESS_TOKEN`, the session JWT in Claude Code self-hosted environments (Team and Enterprise plans, public beta), is verified offline against the JWKS, the public endpoint where Anthropic publishes its verification keys. A token that passes remains valid until its `exp` expiry timestamp, no matter what has happened to the session in the meantime. Anthropic publishes no revocation feed for session tokens, so put bounds on anything your service derives from one.